**Round numbering in `best`: is 1 the baseline?**

*My `/claude-api hillclimb` state file has this line, and I read it as "nothing beat the first run".*

```json
"best": {"round": 1, "test_score": 0.70}
```

That reading is off by one. In the `_state.json` of an eval hill-climbing loop for a Claude-powered app, `best.round` is 0-indexed, and 0 stands for the baseline, the run taken before any change was made. A value of 1 therefore points at the first changed variant, whose results live in `v1/`. Your line says that the first change is the best round so far, with a test score of 0.70. Had the unmodified app still been ahead, the field would read `"round": 0`.